Three weeks into her first developer job, Amara is stuck on the step where her application has to prove who it is to a payment company's service. Her lead has mentioned that there is more than one guide for this, and she wants to pull up the right one without leaving her AI assistant.

The Mastercard Developers plugin for Claude provides authentication guides, meaning guides to how an application identifies itself to an API. Its marketplace listing names three: OAuth 1.0a, OAuth 2.0 and Open Finance. Each has a tool of its own:

- OAuth 1.0a: `get-oauth10a-integration-guide`
- OAuth 2.0: `get-oauth20-integration-guide`
- Open Finance: `get-openfinance-integration-guide`

Once Amara knows which of the three her project uses, the tool with the matching name is the one through which an agent retrieves that Mastercard guide.